**An overnight job that stops to ask**

A nightly agent tidies a retailer's product catalog files. Some mornings the developer finds that it stopped at a tool call and waited for a go-ahead. His quick fix is a loop that approves everything.

That fix should be reversed. The agent runs on Claude Platform's Managed Agents with the `auto` permission policy, set in the agent toolset passed to `client.beta.agents.create` (Python SDK, beta namespace):

```python
"default_config": {"enabled": True, "permission_policy": {"type": "auto"}}
```

Under `auto`, a tool call can pause for approval, and the application's event-stream loop, the code that reads the session's events, supplies the answer. When nobody is watching the run, the answer should be `deny`. Replying `allow` to every paused call is never appropriate, whether or not someone is present. Since the catalog job is unattended, its loop should respond `deny` to each pause.